**"Answer directly without deliberating" stopped working after my upgrade**

*That line kept Claude Fable 5.1 snappy. On Claude Fable 5.2, trivial questions feel slow and pricey. Should I word it more firmly?*

Change the effort level, the API setting that controls thinking depth. Claude Fable 5.1 usually obeys an instruction like yours, but Claude Fable 5.2 differs: when Anthropic tested it, such a line failed to prevent thinking at `medium` effort or higher. From `high` upward, Claude Fable 5.2 thinks ahead of nearly every reply, and `high` is the API default. For easy turns where latency or cost is a problem, pick a lower effort level for just those requests. The five levels are `low`, `medium`, `high`, `xhigh`, and `max`.